**Does the Claude Compliance API only return an event log?**

*I assumed it was just an activity feed. We're a Claude Enterprise customer. Is there more?*

Quite a bit more. Beyond the Activity Feed of organization events, the Compliance API covers these areas for Claude Enterprise organizations:

- The directory of users, roles, and groups across every linked organization.
- The effective settings in force for each organization.
- The underlying chats, files, and projects in claude.ai organizations.
- Sessions in Cowork, Claude Code, Claude Science, Claude for Microsoft 365, the Claude add-ins for Google Docs, Google Sheets, and Google Slides, Claude in Chrome, Claude Tag, and the new projects experience.

How much of this a particular request can reach is set by your credential's type and scopes.